**I ran `claude mcp get` on a server that came with one of my plugins, hoping to see how it launches, and the command and arguments weren't there. Is something broken?**

Nothing is broken; that output changed in Claude Code 2.1.285. For stdio MCP servers provided by plugins, `claude mcp get` now hides three things: the command, the arguments, and the values of the environment variables. The names of the environment variables are still shown, so you can see which variables the server uses without seeing what they contain. The change applies specifically to servers that use the stdio transport and come from a plugin.